**Our admin is about to turn off the MCP connector in the Claude Console. Which API calls should I expect to start failing?**

Three Claude Managed Agents (beta) operations fail while your organization has the Model Context Protocol (MCP) connector off:

- **Session creation**, when the session's agent has MCP servers.
- **Session updates** that add an MCP server.
- **Validation of an MCP OAuth credential** stored in a vault, the registered collection of credentials that sessions reference by ID.

Review any code that starts sessions from MCP-enabled agents, attaches servers to sessions, or validates vault OAuth credentials. Sessions that already exist are treated differently: they continue, but without their MCP tools. The Console setting isn't available on Amazon Bedrock.